`[SME VERIFY: privilege status]` is an inline marker used by the `/chronology` skill in Anthropic's litigation-legal plugin (repository anthropics/claude-for-legal). When documents are mixed or unscreened for privilege (the B-mixed posture), it is added to any timeline entry marked `priv: flag`, meaning privileged or uncertain, or `priv: review`, meaning no call could be made, so that counsel sees it during review. The skill's rationale compares two errors. Under-flagging waives privilege, a one-way door, while over-flagging is corrected by counsel in review, a two-way door. The skill prefers the recoverable error.